**Q: Am I right that bump-plugin-shas puts all its updates into one pull request instead of one per plugin?**

Yes. The `bump-plugin-shas` action from anthropics/claude-plugins-community commits every bump that passed validation to the branch named by its `pr-branch` input, which defaults to `bump/plugin-shas`. It pushes that branch and then opens a single pull request, or updates the existing one. The body of the pull request links back to the workflow run that produced it, and that run serves as the validation evidence for reviewers. The `base-branch` input defaults to the repository's default branch.